# Decision guide: matching Claude API cost levers to how long users can wait

Several Claude Platform levers change latency as well as cost. Start from who is waiting. The figures are from Anthropic's tests and published prices.

**Nobody needs the result soon.** Send the work through the Batch API. The price is 50% lower, quality is the same, and results come back within 24 hours.

**A person pauses between turns.** Count the gaps between requests and choose a prompt cache duration. The 1-hour duration is worthwhile once enough turns follow a pause: the 5-minute default cost 54% more at 1 such turn in 10, and about the same at 1 in 20. Quality does not change. On earlier models, the 1-hour cache stayed warm after a pause.

**Responses should be both quicker and cheaper.** Two prompt changes did this without losing quality. Asking for shorter answers produced 39% fewer output tokens and a bill about 13% lower. A prompt audit, a review of your prompts against the model you currently run, saved 14% on each of the two model upgrades tested. Runs finished sooner because they used fewer tool rounds, and quality improved on one upgrade.

**Speed is worth paying for.** Fast mode delivers up to 2.5x higher output tokens per second at no quality cost. Its token prices are double the standard ones, so it is not a way to save. A response's `usage.speed` value of `"fast"` means fast mode rates apply.

**You are considering an advisor.** Adding a second model as an advisor meant about 1.4 extra calls per attempt on coding, and cost about 2.1 times the model alone on a coding benchmark. The small coding gain may be chance, and chart reading got worse.